**Q: We shipped an update to a desktop extension our organization already owns. I filtered the Compliance API on `desktop_extension_uploaded` to track releases like that. Right filter?**

There is a dedicated type for that case. The Compliance API activity feed (`GET /v1/compliance/activities`) uses `desktop_extension_version_uploaded` to record that a new version of an existing org-owned desktop extension was uploaded. Filter on it to track updates:

```
GET /v1/compliance/activities?activity_types[]=desktop_extension_version_uploaded
```

The activity has an `extension_id` string for the extension, a `version` string, and an optional `attestations` array. The type you were filtering on, `desktop_extension_uploaded`, describes a desktop extension being uploaded globally by an admin or org-scoped by an org owner.